**The merchant agent on the Claude Agent SDK: how the pieces fit**

Anthropic's anthropics/commerce-agents repository on GitHub contains a merchant agent, which a business's staff use to run the back office. The `merchant_agent_sdk` package, in `merchant-agent/runtime-agent-sdk`, runs that agent on the Claude Agent SDK. The SDK handles the loop, caching and skill loading. The package contributes the same static prompt, skills, tool contracts and executor as the sibling `runtime-messages-api` runtime, and adds a console that approves changes. Its README recommends it when the host consumes a finished turn and builds on the SDK's loop.

Two processes cooperate. The SDK starts the Claude Code CLI, which issues `mcp__merchant__*` tool calls. In the deployer's own process, `merchant_tools.py` receives them as an in-process MCP server over `MerchantToolExecutor`. `agent.py` holds `make_options()`, which builds the options, and `run_turn()`, which sends a turn and collects it. The store sits behind a `MerchantBackend`: the mock `MockRetailMerchant` by default, and the deployer's own backend in production.

Tools come from the shared registry. `merchant_tools.py` registers every contract in `merchant_agent.tools.registry`, with descriptions and schemas, except `load_skill` and `run_analysis`. The options allow-list those names under `permission_mode="dontAsk"`. `Skill` is the only built-in tool mounted, joined by `Task`, the delegation transport, when analysis is enabled.

Skills are shared as well. `ensure_project_skills` links `../skills/*` into the directory's gitignored `.claude/skills/`, and the options allow the `Skill` tool for those names. The static prompt from `merchant_agent.prompt` carries the same skill index plus `SKILL_TOOL_ADAPTER`, found in `commerce_common/agent_sdk.py`, which directs the model to `Skill` in place of `load_skill`.